**Stopping the same mistake from recurring in Claude Code**

Correcting the same thing again and again is a sign that the correction should become a rule. Describe the mistake and ask Claude Code to write it down: `you keep using default exports when this project uses named exports. add a rule to CLAUDE.md so this stops happening`. To collect lessons from a whole session, send `summarize what we did this session and suggest what to add to CLAUDE.md`. Both prompts target CLAUDE.md, the file whose recorded conventions each Claude Code session begins with.